Managed care hours at one home care agency rose from 4,000 to 8,000 per week while the team stayed the same size, an Anthropic customer case study reports. It separately cites an automation rate of 97%+ on targeted workflows once deployment is complete. These numbers belong to Zingage, the AI agent platform for home-based care that uses Claude as its reasoning layer.